One member paired with one course is the unit in which Anthropic's Claude Academy (academy.claude.com, a site of courses on how to use Claude) reports learning activity. That pairing is named an enrollment. When the Admin API lists an organization's enrollments, you can recognize each by its `type`, which is `academy_enrollment`, and tell them apart by `id`, for example `acen_01HXYZABCDEFGH`. Listing them is open to Claude Enterprise organizations only, excluding those with HIPAA readiness enabled.